A cost lever can only be proposed for Claude code if the feature behind it exists where that code runs, and features are not uniform everywhere. Six options have to be told apart: Foundry, Vertex, Bedrock, Claude Models on Google Cloud (Anthropic managed), Claude Platform on AWS, and the first-party Anthropic API. Identifying which one the project uses narrows the candidate levers, which is why `/claude-api cost-optimize` establishes the target platform during Step 0.